Keeping an automated desktop separate from everything else, while still being able to watch it and step in, takes both a boundary and a way through it. Anthropic's reference implementation for Claude's computer use tool provides the way through with port mappings, which allow viewing and interacting with the environment. The boundary, chosen for security and isolation, encloses every part of the computing environment, from the virtual display to the agent loop. That boundary is a Docker container.